**Briefing: cautions and debugging aids in the zoom-video-sdk-flutter skill**

*Subject.* The partner-built Zoom plugin for Claude, in the GitHub repository anthropics/knowledge-work-plugins, includes a skill called `zoom-video-sdk-flutter` for Flutter work on the Zoom Video SDK.

*How it is declared.* The skill carries the setting `user-invocable: false`. Six trigger phrases are attached to it: "video sdk flutter", "zoom flutter video sdk", "flutter video session", "flutter_zoom_videosdk", "zoom custom video flutter" and "flutter live transcription zoom".

*Caution on credentials.* One core note reads, "Keep SDK credentials server-side; generate JWT token on backend." A JWT is a JSON Web Token. The skill describes joining a session as a tokenized session join flow and gives the pattern in `examples/session-join-pattern.md`.

*Caution on versions.* Another note says, "Feature support and enum names can drift by wrapper/native version." Two versions matter: that of the Flutter wrapper and that of the native SDK. Which features are supported, and what the enums are called, can differ depending on either one.

*Where to look.* The skill's files divide the debugging work as follows:

- `RUNBOOK.md` is a preflight and debugging checklist sized at 5 minutes.
- `examples/setup-guide.md` handles package setup together with platform prerequisites.
- `troubleshooting/version-drift.md` addresses drift between versions.
- `troubleshooting/deprecated-and-contradictions.md` covers deprecated items and contradictions.
- `troubleshooting/common-issues.md` is the third troubleshooting document.

*Reference material.* The skill also links a Flutter Reference Index, a Module Map and an Official Sources document in its `references/` folder.